The destination check in the stakeholder-summary skill, part of the commercial-legal plugin in Anthropic's claude-for-legal repository, runs before any output is produced. If the user has named a destination, such as a channel, a distribution list, a counterparty or "everyone", Claude asks whether it is inside the privilege circle. According to the skill, the protection is waived by public channels, company-wide lists, counterparty or opposing counsel, vendors, and, for work product, clients.